**We run services in Java, PHP, Rust and C#, and I keep misspelling the method that checks a stored OAuth credential. Is there a cheat sheet?**

The Claude Managed Agents (beta) call that validates an `mcp_oauth` vault credential, and tells you why its refresh failed, is spelled differently across these four SDKs:

- Java: `client.beta().vaults().credentials().mcpOAuthValidate(...)`
- PHP: `$client->beta->vaults->credentials->mcpOAuthValidate(...)`
- Rust: `client.beta().vaults().credentials().mcp_oauth_validate(...)`
- C#: `client.Beta.Vaults.Credentials.McpOAuthValidate(...)`

Java and PHP share the camelCase name but reach it differently: Java chains method calls, and PHP uses `->` property access. Rust chains calls the way Java does and ends in snake_case. C# capitalizes every segment after `client`. All four correspond to `POST /v1/vaults/{vault_id}/credentials/{credential_id}/mcp_oauth_validate`.